Deciding between a cease-and-desist, a cure letter and a suit, and setting escalation triggers for each infringement type, belongs to one group of settings in Anthropic's IP Counsel plugin, named Enforcement posture. How firmly to act on marketplace takedowns, domain squatters and parody or fair use calls belongs to a different group, named Brand protection. A user can review and change either one through `/ip-legal:customize`, the profile-editing skill of the ip-legal plugin in the claude-for-legal GitHub repository.